**Q: I'm adding a connector in Claude for Government, and its sign-in provider only accepts the OAuth redirect on a port we registered in advance. Where do I enter that port?**

Use the **Callback port** field. Claude for Government release 2026.10.14.2 added **Callback port** and **Callback host** to the **OAuth (pre-registered app)** option for connectors, under Config > Integrations. They exist for sign-in providers that accept the redirect only on a registered port or host. Enter the registered port in **Callback port**, and use **Callback host** if the provider restricts the host. The Compliance API records both values.